**What is Tines 3B? I saw it listed among the Claude marketplace plugins.**

According to its listing in the Claude marketplace, Tines 3B is an AI-native platform for building agents, apps, and automations. The marketplace entry offers a connector that links Claude to that platform. With the connector added, Claude can build workflows in Tines 3B, run and debug them, manage connectors and skills, and handle administration and reports. The platform is where the agents, apps, and automations live, and the connector is how Claude reaches them from a conversation.